Read-only mode is a Claude Tag control that an organization owner switches on, and it has two uses for Claude in Slack. When Claude is limited to approved channels, it stops people from turning Claude on by hand. When settings are synced from version control, it stops most manual changes between runs. It doesn't block API requests, so calls to the Claude Tag API keep working while the mode is on. That API is in beta and available only to Claude Enterprise organizations.